**Q: I launch Claude Code with a custom `--setting-sources` list, and my claude.ai skills aren't syncing. Could that flag be responsible, or is it something my admin did?**

Either one can cause it. A Claude Code terminal session started with a `--setting-sources` list that omits `user` doesn't sync the skills enabled for your claude.ai account, so check whether `user` is in your list. On the admin side, a session where managed settings lock skills to plugin sources doesn't sync them either. Both restrictions hold with or without the `CLAUDE_CODE_SYNC_SKILLS` environment variable, so setting it to `1` won't get around them. Run `/skills` in a new session and look for the `claude.ai sync` group to see whether anything synced.